Automating changes to Claude API organization resources, such as workspaces or service accounts, requires the pipeline to hold an organization-level credential. With the beta `anthropics/anthropic` Terraform provider, the setup involves a service account that has `organization_role` set to `admin`. A Workload Identity Federation rule then targets that account. The rule has to be made in the Claude Console, the only place able to create one carrying the needed scope, `org:admin`.